To watch for a pattern and display a message whenever it matches, a user of Anthropic's hookify plugin (from the claude-plugins-official GitHub repository) writes a markdown file that opens with YAML frontmatter and saves it at the path `.claude/hookify.{rule-name}.local.md`, replacing `{rule-name}` with the name chosen for it. Such a file is called a hookify rule, and the plugin's writing-hookify-rules skill documents its format.